A data analyst returns from leave and inherits a colleague's half-finished training data project. Before changing anything, she wants to see what datasets exist, where each one stands, how good it is and how to get a copy out.

The Adaption plugin in the Claude marketplace connects Claude to her Adaption account and includes five tools for inspecting datasets:

- `list_datasets`
- `get_dataset`
- `get_dataset_status`
- `get_dataset_evaluation`
- `get_dataset_export_links`

The last two line up with features that the plugin's listing describes: reviewing quality evaluations and getting export links.

She reaches these tools by talking to Claude. The example prompt "List my Adaption datasets" gives her an opening request, and she can follow it by asking about one dataset's status, its evaluation or its export links.